**Q: I'm writing a helper for anthropic-sdk-rust that feeds a response back into the next request. Anything I should watch for when building that request?**

The repository's CLAUDE.md has four rules that apply to a helper, meaning hand-written public code built on the generated client. When API output goes into a new request, carry the raw data across, because rebuilding it from typed properties drops whatever this SDK version doesn't model. For a value you mean to omit, leave the key out instead of sending `null`, since the API can treat the two differently. Treat an empty list as a real value, not as an absent one. And never change a list or map the caller passed; copy it first.